The operations director of a mid-sized lab wants to know whether an AI assistant would help only her programmers or also the biologists who never run big analyses. One answer comes from the Garvan Institute of Medical Research, an Australian biomedical institute that adopted Claude across its research and operations. In Anthropic's customer Q&A, Chief Scientific Officer Professor Sarah Kummerfeld said Claude was changing the way the institute thinks about its work, "from the most basic tasks to large-scale analyses that people previously wouldn't have been able to do themselves." She described a separate gain for staff who were already technical: they were much more efficient, so they could think about problems at a higher level "rather than getting down in the weeds." By her account, both groups benefited, for different reasons.